A developer filling in the `.env` file for a Zoom WebSockets integration has four standard keys to consider, according to the partner-built Zoom plugin for Claude in the anthropics/knowledge-work-plugins GitHub repository. Its websockets skill covers the OAuth app's identity, the OAuth app's secret, the account-level token grant for service apps, and the stored identifier used for reconnecting or resuming a subscription. In that order, the variable names are:

```
ZOOM_CLIENT_ID
ZOOM_CLIENT_SECRET
ZOOM_ACCOUNT_ID
ZOOM_SUBSCRIPTION_ID
```